Every script that edits an unpacked Word document shifts the line numbers in its XML, so positions noted before one batch of tracked changes are out of date for the next. The remedy is a fresh grep of `word/document.xml` right before each new script is written, which yields up-to-date line numbers and verifies the text. Claude is instructed to always do this by the docx skill in the resume-generator demo of Anthropic's claude-agent-sdk-demos repository.